A birdwatching log written in C# lets members attach a snapshot and ask what species it shows. Sending plain text to Claude compiled fine, but after the developer put a picture and a question inside square brackets as the message body, the build stopped with error CS9174.

The cause is the collection expression. In the Claude API C# SDK, a message's `Content` that carries several blocks, such as images, documents and text, takes a `List<ContentBlockParam>`, and a bare `[...]` in that position triggers CS9174. Spelling out the list type fixes the build:

```csharp
new UserMessageParam
{
    Content = new List<ContentBlockParam>
    {
        new ImageBlockParam { Source = new UrlImageSource { Url = "https://example.com/heron.jpg" } },
        new TextBlockParam { Text = "Which bird is this?" },
    },
},
```

The outer `Messages = [ ... ]` property on `MessageCreateParams` can keep its brackets. The error concerns the message's `Content`.